`user.interrupt` doubles as a recovery tool for Claude Managed Agents sessions on self-hosted environments. If the worker fails the work item it claimed, on a memory-store mount error for example, the session rests at `idle` with `stop_reason: requires_action` and emits no error event. An interrupt sent then puts the work back in the queue for the next worker claim. This case departs from the general rule, under which interrupting a session that is already `idle` is normally a no-op.